Seven headings organize what Anthropic's AI Governance plugin records about a legal team's practice. The first two are Company profile and Use case registry. Impact assessment house style, Vendor AI governance and AI policy commitments come next, and the last two are Governance team and escalation and Seed documents. Together they make up the AI Governance Practice Profile template, which the cold-start-interview skill of `ai-governance-legal` (claude-for-legal repository) fills in.